An administrator who wants to link Claude to an outside tool during a Claude Enterprise rollout has a choice of architecture to make. One route runs on Remote MCP (MCP stands for Model Context Protocol), and connectors built this way are called web-based connectors or web connectors. The alternative goes by the name desktop connectors. Claude's pre-built web connectors belong to the Remote MCP side of this split.